Adding, deleting and listing feature flag custom properties in CloudBees Unify, a DevSecOps platform, match the tool names `flag_custom_properties_add`, `flag_custom_properties_delete` and `flag_custom_properties_list`. Two further names refer to usage: `flag_custom_properties_flag_usage_per_environment` and `flag_custom_properties_target_group_usage`. An AI agent finds these five custom property tools in the CloudBees Unify MCP Server, a connector on the Claude marketplace.